Now and then, a request to queue a batch of shipping labels dies halfway at a plant nursery's web shop. A staff member asks Claude again, and the warehouse ends up with two sets. The developer searches for a pattern in the hour of the failures and finds none.

Behind a Claude Enterprise MCP tunnel, any call in progress can fail when the tunnel client's connections close. That happens routinely, at any time of day. The member or Claude then has to send the failed call again, and a long call has more risk of being cut off.

The remedy lives in the MCP server: make long-running tools safe to call more than once. Here, the label tool could check whether an order already has labels queued before it creates any.